**Q: I hooked up an MCP server to Claude Code. Is the connection enough, or should I write something about it somewhere?**

Write about it in CLAUDE.md, the project file that Claude Code loads into every conversation. Anthropic's guide "Using CLAUDE.md files: Customizing Claude Code for your codebase" (November 25, 2025) recommends documenting a configured MCP (Model Context Protocol) server there so that Claude understands how to use it. The guide illustrates this with a sample entry for an organization's Slack MCP server:

```
### Slack MCP
- Posts to #dev-notifications channel only
- Use for deployment notifications and build failures
- Do not use for individual PR updates (those go through GitHub webhooks)
- Rate limited to 10 messages per hour
```

The channel and the limit are example values. The pattern to copy covers where the server may post, what it is for, what it is not for, and its rate limit.